Code execution and file creation is the Claude feature that lets Claude run code inside a conversation to produce files. A user describes what they want in natural language, and Claude generates an Excel spreadsheet (.xlsx), a PowerPoint presentation (.pptx), a Word document (.docx) or a PDF file. The finished file can be downloaded directly from the conversation, or it can be saved directly to Google Drive.